Discounted cash flow (DCF) work, comparable company analysis (comps), leveraged buyout (LBO) modeling, 3-statement models, competitive analysis and deck QC (quality checks on pitch decks) are grouped together in one Claude marketplace plugin. The listing sums up that group as "Core financial modeling and analysis tools". Someone looking for those six capabilities in the marketplace finds them under the name Financial Analysis.